**Anthropic emailed me saying my Claude API key was found on GitHub, and now it's deactivated. I removed it from the repo, so can I just switch it back on?**

Don't turn it back on. Delete that key, create a new one, and update any apps that used the old key.

The email comes from Anthropic's partnership with GitHub through GitHub's Secret scanning partner program. GitHub actively scans public repositories for exposed Claude API keys. When it detects one in a public GitHub repository, it notifies Anthropic immediately. Anthropic then deactivates the exposed key automatically to prevent potential abuse and sends the affected user a detailed email about the incident, which is the message you received.